To let Claude hold off until a long-running custom tool call delivers its output, a Claude Messages API request lists one extra entry in `tools` next to the custom tools. You don't choose this entry's name or type, since both are constants: the name is `wait` and the type is `wait_20261101`. A declaration with an optional 600-second limit per wait looks like this:

```json
{ "type": "wait_20261101", "name": "wait", "max_wait_seconds": 600 }
```

This entry is the wait tool of the async tools feature.